An IT lead at an architecture firm looks after forty Macs and a few in-house add-ons that run checks when Claude takes an action. He planned to push the November update to every machine on the same afternoon.

Those checks are plugin hooks in Claude Desktop, and this update called for a trial first. Claude Desktop v7.37095.0 (2026-11-24) changed how plugin hooks run on macOS in Cowork and Chat, and in the Code tab of third-party deployments. After the change, some hooks could block actions that they didn't block before.

The release notes advised testing plugins' hooks on one Mac with this version before other computers updated. The IT lead therefore updated a single Mac to v7.37095.0, ran the firm's usual tasks with each plugin, and watched for newly blocked actions before he updated the rest.